# Method and step files in the single agent loop kit, side by side

Anthropic's single agent loop kit describes its method for consolidating subagents in three stages, followed by upkeep. Its Claude Code skill holds that work in six step files under `skill/steps/`. The entry point, `skill/SKILL.md`, is short and points at one step file at a time.

| Part of the method | Step file | What the file covers |
| --- | --- | --- |
| Opening audit | `00-audit.md` | Inventory every subagent and give each a verdict |
| Measure | `01-baseline.md` | Reuse evals, fill gaps or build one if there is none, score today's system |
| Combine | `02-merge.md` | Merge two subagents that always run together |
| Fold | `03-fold.md` | Fold a subagent into a skill and tools |
| Fold, for a subagent that stays | `04-as-tool.md` | Keep a subagent, but call it as a tool with a structured result |
| Keeping it healthy | `05-upkeep.md` | Shrink the prompt, prune skills, settle ownership |

Measure means locating existing evals, closing their gaps and scoring the system before it changes. Combine applies to subagents that always run together. Fold takes those that remain, converts each into a skill and tools in the main agent, one at a time, and compares the results. That last stage has two outcomes: a subagent that earns its own context is kept and called as a tool instead of being folded away.

On ownership, one of the topics of `05-upkeep.md`, the kit recommends a split. One small team owns the system prompt and the shared eval, while each domain team owns its skills.